**Which parameter puts text in the box when a link opens a new Claude Code session on mobile? A coworker used `prompt`, but I've also seen `q`.**

Both work. In a `claude://code/new` link to the Claude mobile app for iOS or Android, `q` holds the text that prefills the new-session composer, and `prompt` is accepted as an alias for it. These two links give the same result:

```
claude://code/new?q=Fix%20the%20failing%20test
claude://code/new?prompt=Fix%20the%20failing%20test
```

The parameter is optional, so `claude://code/new` alone still opens the composer. URL-encode the text, using `%20` for spaces, and keep in mind that the account needs Claude Code access for the link to work.